**Scope of the scan-plugins pin check: markdown is excluded**

The static pin check in the scan-plugins GitHub Action (anthropics/claude-plugins-community) flags MCP servers that launch floating, unpinned packages. It deliberately does not cover package invocations written inside a plugin's `skills/`, `commands/` or `agents/` markdown. The action's README gives the reason: those invocations run agent-invoked and permission-gated, which is a different trust shape from an auto-launch at session start, the case the check is aimed at.